# Questions and answers: AD FS as the gateway identity provider in Claude Desktop on 3P

Claude Desktop on third-party (3P) can send a user's token from an external identity provider to a self-hosted LLM gateway. These answers concern the attributes of `inferenceGatewayOidc`, which is deprecated in favor of `inferenceIdpOidc` and keeps working.

**What is the minimum to identify the provider?**
`clientId` is required and refers to the desktop app's registration as a public client with PKCE. Add either `issuer` or the pair `authorizationUrl` and `tokenUrl`, all over HTTPS. The issuer is the discovery URL minus `/.well-known/openid-configuration`, with a final slash when the discovery document's `issuer` has one.

**When does `resource` apply?**
It names the access-token audience of the gateway or proxy, as an https URL or an AD FS relying-party identifier. Use it only when `bearerTokenType` is `access_token` and the provider supports RFC 8707. Entra ID deployments leave it unset.

**Can I enter the trust's GUID or a plain name?**
No. The app sends a scheme-less value as `https://<value>`, so neither one matches. Add an identifier that starts with `https://` or `urn:` to the relying-party trust, then enter that identifier.

**What happens if I change `resource` later?**
Users must sign in again.

**The authorization server rejects `offline_access` as unknown. What now?**
In access-token mode the app adds that scope to obtain a refresh token for silent refresh, because `appendOfflineAccess` defaults to `true`. This rejection is the one case for setting it to `false`. Then put the server's own refresh-token scope in `scopes`.

**Why was the sign-in callback rejected for its referrer?**
The referring host was neither the authorization URL's host nor a listed extra. The app log names it; add that hostname to the space-separated `additionalRedirectReferrerHosts`.